Capitalization and naming differ by language when you generate an end customer's Verification Portal enrollment link for a user profile on Claude Platform on AWS, though the call is always in beta. TypeScript and PHP write `URL` in capitals: `client.beta.userProfiles.createEnrollmentURL()` and `$client->beta->userProfiles->createEnrollmentURL()`. Java and C# write `Url`: `client.beta().userProfiles().createEnrollmentUrl()` and `client.Beta.UserProfiles.CreateEnrollmentUrl()`. Go starts with `New`, as in `client.Beta.UserProfiles.NewEnrollmentURL()`, and Rust uses snake case, as in `client.beta().user_profiles().create_enrollment_url()`. From a terminal, run `ant beta:user-profiles create-enrollment-url`.